Connecting Terraform to an organization on the Claude API takes three pieces. One tells Terraform where the provider comes from and which version to use, one declares a variable for the organization ID, and one hands that variable to the provider. Together they form the starting configuration for `anthropics/anthropic`, the beta Anthropic Terraform provider:

```hcl
terraform {
  required_providers {
    anthropic = {
      source  = "anthropics/anthropic"
      version = "~> 0.3.0" # replace with the newest minor version on the Registry
    }
  }
}

variable "organization_id" {
  type = string
}

provider "anthropic" {
  organization_id = var.organization_id
}
```